A contributor to Anthropic's Small Business plugin wants to see how first-session setup should go when an owner's software has nothing built in but can still be linked through a third-party service. Which example covers that?

Branch C of the `smb-onboard` skill's happy-path example file does, under the title "Owner's tool has no native connector, connects through Zapier." It uses a made-up owner, Priya, who runs a two-truck HVAC repair company. Her primary headache is scheduling overload: she cannot tell which jobs are open until she is already at the shop. Her field-service tool is ServiceTrade, which the example presents as having no native connector while being available on Zapier. The transcript follows her from naming that tool to connecting it, and a checklist of pass criteria comes after. The file lives in the GitHub repository anthropics/knowledge-work-plugins.